Atlassian, the maker of Jira and Confluence, saw more than 5 million AI agents run in its customers' business workflows in a single month, according to Anthropic's case study on the company. The case study says the figure keeps climbing as customers drop agents into more loops across their workflows. It credits Claude with driving the most complex of those experiences.